Scrolling through a long agent run, Ingrid sees web searches, page fetches and grading results mixed together. She teaches a data journalism course and wants to show students only the moments when one document, `brief.md`, changed.

The event log of a Claude Managed Agents (beta) session can be filtered with two tests. Skip any event whose type isn't `agent.tool_use`, the type for tool calls, and skip any whose `file_path` input doesn't contain the file name. Then branch on `ev.name`. With Anthropic's Python SDK, `client = anthropic.Anthropic()` and an existing `session`:

```python
BETAS = ["managed-agents-2026-04-01"]
for ev in client.beta.sessions.events.list(session.id, limit=1000, betas=BETAS):
    if ev.type != "agent.tool_use" or "brief.md" not in str(ev.input.get("file_path", "")):
        continue
    if ev.name == "write":
        print(len(ev.input["content"]))
    elif ev.name == "edit":
        print(ev.input["old_string"], ev.input["new_string"])
```

The empty default in `.get("file_path", "")` means tool calls without a path are skipped too.